A hackathon organizer wants every sign-up form to ask for a team name, and only the mentor admission to ask about areas of expertise. His developer looks for these form fields in the Zoom Events API and finds them, as registration questions, under the Ticket Types tag. The partner-built Zoom plugin for Claude lists them at two levels, each read with GET and updated with PUT:

```
/zoom_events/events/{eventId}/questions
/zoom_events/events/{eventId}/ticket_types/{ticketTypeId}/questions
```

The first path holds the questions for the event, with operations `getRegistrationQuestionsForEvent` and `updateRegistrationQuestionsForEvent`. The second holds the questions for one ticket type, with `getRegistrationQuestionsForTicketType` and `updateRegistrationQuestionsForTicketType`. The developer sends the team-name question with PUT on the event path and the expertise question with PUT on the mentor ticket type's path.